Sign-in connections matter to an app offering signing in with Claude (beta) in four situations: it stores users' refresh tokens, a user asks whether the app is linked to their account, access for one user has to end (after a token leak, say), or a refresh that used to work returns an error. A connection is the record of a lasting link between the app and a Claude account. An app that needs user details only at sign-in follows the plain sign-in flow, and an organization that linked the app for billing is managed as a linked customer.